**Q: How many messages do I cut from the front after summarizing? Can I hold on to the original first user message for flavor?**

Cut exactly the messages that you sent to the compaction request, and keep none of them, the first one included. In Claude API on-demand compaction (beta `compact-2026-09-04`), the returned `compaction` block stands in for that whole range. Anything appended after the compaction request went out stays, along with its thinking blocks, which continue to verify.

In Python, where `sent` is the `messages` list of the compaction request and `block` is the returned block:

```python
kept = history[len(sent):]
messages = [{"role": "assistant", "content": [block]}] + kept
```

Record `sent` when you make the request, so the cut point is never guessed.